**Check eligibility and move traffic** is the final step in setting up zero data retention (ZDR) for end customers, a company's own customers, on Claude Platform, Claude Platform on AWS and Claude Models on Google Cloud (Anthropic managed or Google managed). In it, the company checks which end customers are eligible, marks them and moves their traffic. The step carries a rule about communication: an end customer must not be told that ZDR applies until access is on, the customer's eligibility is recorded, the customer is marked, and the customer's traffic has been moved.